A nursing instructor named Tobias has one free afternoon between clinical rotations. He would like to learn something structured about working with AI as a teacher, and he wants something to show for it afterward. A program spread across several weeks is out of the question.

"AI Fluency for educators," a course on Claude Academy, fits the time he has. It runs about 1.5 hours and includes 1 quiz. Once Tobias finishes the course, he has the opportunity to take a final assessment, and through it he can earn a completion badge. His plan for the afternoon is therefore simple: set aside roughly an hour and a half for the course, and when he reaches the end, take the final assessment to earn the badge.